Contributing from a GitHub fork means doing the first two steps by hand before Claude Code takes over. Push your branch, create the pull request on GitHub, and then type `/ship` in Claude Code. If you want Claude to keep following up on the pull request afterward (the ongoing work that Claude Code calls a watch), check that the clone also has a remote pointing at the target repository, the one that will receive the pull request.